Sample text pasted straight after the directions in a prompt has no marker to show that it is only an illustration. To let current Claude models (Claude 4.6 and later, and Claude Haiku 4.5) tell samples apart from instructions, the examples should be structured with XML tags. One sample goes inside an `<example>` tag, and several such samples are enclosed together in `<examples>`:

```xml
<examples>
  <example>Sample greeting A</example>
  <example>Sample greeting B</example>
  <example>Sample greeting C</example>
</examples>
```